**The two test modules for the Redis `SessionStore` adapter**

`tests/test_example_redis_session_store.py` holds the unit tests for the Claude Agent SDK for Python's reference Redis `SessionStore` adapter (a transcript storage backend), and it mocks Redis in-process with `fakeredis`. A second module, `tests/test_example_redis_session_store_live.py`, exercises the adapter against a real Redis server and is skipped unless `SESSION_STORE_REDIS_URL` is set. Each live run writes under a random `test-{hex}` prefix, then removes those keys with `SCAN`/`DEL` on teardown.

```bash
pytest tests/test_example_redis_session_store.py -v

docker run -d -p 6379:6379 redis:7-alpine
SESSION_STORE_REDIS_URL=redis://localhost:6379/0 \
    pytest tests/test_example_redis_session_store_live.py -v
```